# How to move a Jira Cloud issue to a new status

These steps follow the Jira API reference in the jira-api skill of Anthropic's claude-tag-plugins repository. A transition is the step that takes an issue from its current status to another.

1. **Ask which moves are possible.** `GET /rest/api/3/issue/{keyOrId}/transitions` returns only the transitions that are valid from the issue's current status. Add `expand=transitions.fields` to see which fields each one requires.

2. **Look up the values you need.** If a resolution is required, read the choices with the paged `GET /rest/api/3/resolution/search`. The list-all endpoint for resolutions is deprecated, and the same holds for priorities, which use the paged `GET /rest/api/3/priority/search`. All statuses come from `GET /rest/api/3/status`, one status from `/rest/api/3/status/{idOrName}`, and the `To Do` / `In Progress` / `Done` rollups from `GET /rest/api/3/statuscategory`.

3. **Perform the transition.** Send a `POST` to the same transitions path. One request can carry the transition ID, field values and a comment in Atlassian Document Format (ADF), the JSON tree that Jira uses for comment bodies:

```
{"transition":{"id":"31"},"fields":{"resolution":{"name":"Done"}},"update":{"comment":[{"add":{"body":<ADF>}}]}}
```

A successful call returns `204`.

4. **Mention a colleague if needed.** Inside the ADF comment, use the node `{"type":"mention","attrs":{"id":"<accountId>"}}` with that person's `accountId`. To read ADF content back in legible form, request `expand=renderedFields` for HTML, or join the `text` nodes while walking the tree.

5. **Inspect the workflow behind the issue.** `GET /rest/api/3/workflowscheme/project` with the param `projectId` shows which workflow scheme the project uses, and `GET /rest/api/3/workflows/search` returns workflow definitions.